`status_code`, `status`, and `StatusCode` expose the HTTP status on Claude SDK errors, which matters for a status such as 402 that has no class of its own. Python pairs `status_code` with `APIStatusError`, TypeScript pairs `status` with `APIError`, and C# pairs `StatusCode` with `Anthropic4xxException`. A Python example, where `send_request` is your own function:

```python
try:
    send_request()
except anthropic.APIStatusError as e:
    if e.status_code == 402:
        ...  # billing_error
    else:
        raise
```